**`disabledBuiltinTools` changes in Claude Desktop v19.9903.0**

`disabledBuiltinTools` is the Claude Desktop managed configuration key whose entries turn off built-in tools. Release v19.9903.0 (2026-12-10) extended it in two ways. An entry for `WebSearch` or `WebFetch` could now be an object with the fields `tool` and `surfaces`, so that the entry covered only Code, or covered everything except Code. The release also recognized the entry `mcp__memory`, which turned off Claude's memory outside Code.